Membership in a Claude Enterprise tenant is the condition for getting a Compliance Access Key; other organizations can't provision one for the Compliance API. For those that qualify, the place of creation affects coverage: unless the key is made at admin.claude.com, it applies to one organization. Whatever access the Compliance Access Key has is settled when it is created.